**Claude corrected a grading rubric partway through my `/claude-api hillclimb` run and is now asking whether the earlier rounds count. Why ask me?**

Because rounds scored under the old rubric aren't kept by default. `/claude-api hillclimb` tunes a Claude-powered app against a fixed eval, and a rubric change alters the signal those rounds were chasing. The sequence is to re-grade every variant from its stored outputs, measure the shift between old and new grades, and then decide with you whether the existing rounds still stand. Look at how many cases moved and whether the ranking changed. If the previous best variant still leads and its margin over baseline held, the loop keeps going. If the ranking flipped or the lead shrank to noise, the proposal is to restart from baseline.